**Security rotates our gateway credentials every few minutes, so pasting a key into an env var is out. How does self-hosted Claude Managed Agents cope with that?**

Set `inference.credentials.supplier` to `oauth_exchange` in the server's settings file. That supplier is for a model gateway (a service you run that receives the server's model calls) that takes short-lived tokens.

The self-hosted server then gets each token in two steps. It first calls an HTTP callback that you build, and the callback returns an assertion: a signed statement, usually a JSON Web Token (JWT). The server next exchanges that assertion at your OAuth token endpoint and receives an access token, which it sends to the gateway. Use this supplier with `inference.provider` set to `gateway`, and restart your servers after the change.